Suppose a financial analysis agent in Claude Managed Agents needs both Anthropic's Excel skill and a skill your organization built. In Python, each one is described by a dictionary with `type` and `skill_id` keys, and `version` may be added:

```python
agent = client.beta.agents.create(
    name="Financial Agent",
    model="claude-opus-5-6",
    system="You are a financial analysis agent.",
    skills=[
        {"type": "anthropic", "skill_id": "xlsx"},
        {"type": "custom", "skill_id": "skill_abc123", "version": "latest"},
    ]
)
```

Both dictionaries go into one list, which is handed over as the `skills` keyword argument of `client.beta.agents.create()`.